**Q: New to EFS here. What parts of our app's setup are missing from the Transcripts a customer gets in their own bucket?**

Four things. On Claude Platform, when a customer holds their own bucket under Enterprise Frontier Safeguards (EFS), their Transcripts leave out:

- your system prompt
- your tool definitions
- your MCP server definitions
- your output schemas

"Your" here means the platform company whose organization carries the customer's traffic. A customer who opens a Transcript in their Amazon S3 or Google Cloud Storage bucket won't find those items in it, so explain the omissions when you set them up. This list is stated for Claude Platform, so don't assume it for other platforms.